**Worked example: from a finished retro to sprint planning with Claude and Miro**

Consider a team lead whose team has just held a retro, a look back at recent work, on a Miro board. The lead has added the Miro connector from the claude.com marketplace to Claude and wants to prepare the next planning meeting.

*Step one: summarize.* The lead pastes the board's URL into Claude and asks what came out of the session. The connector's listing describes this use: Claude pulls themes, decisions and open questions from retros, and it does the same for planning sessions and strategy maps. If the lead wants to see whether a topic came up elsewhere, Claude can search every board that the lead has access to.

*Step two: handle the comments.* Teammates have left remarks around the board. The listing calls this use case "Act on feedback agentically". Claude can read the comments, reply in-thread, resolve them, and turn the scattered discussion into a clear list of action items placed right on the board. The connector's three comment tools have matching names: `comment_list_comments`, `comment_reply` and `comment_resolve`.

*Step three: build the next board.* Finally the lead asks for a sprint planning board. Claude can create a new Miro board from scratch with a ready-to-run layout, using frames, sticky notes, cards, tables, docs and images. Sprint planning is one of three layout purposes that the listing names, alongside retros and product strategy.